Replit Agent 4 let one developer in India build their first applications entirely from a phone, according to Anthropic's Replit case study. The developer earned enough to buy a laptop and now builds enterprise systems on the Replit platform. The case study offers the story as evidence of the global reach of Replit, the agentic software creation platform powered by Claude.